An elementary principal observed a first-grade lesson that opened with a volcano video, moved to a teacher explanation, and ended with children drawing pretty pictures. She wants firm criteria for what should change.

The `k12-lesson-plan-creation` skill in Anthropic's anthropics/k12-teacher-skills repository sets three non-negotiables for the K–2 science lessons it builds, and that lesson misses all three. First, phenomena must be directly observable, with no abstract explanations and no videos of distant phenomena as the primary hook. Second, investigation comes before explanation: students collect data first, and the teacher does not explain the phenomenon before they investigate. Third, models are the primary representation, defined as "drawings that show mechanism, not just illustration."